The product manager for a tutoring tool wants two features in the company's Zoom App: a greeting that shows the user's name, and a panel that shows details of the current meeting. She asks her engineer where each can work.

The Zoom Apps SDK reference in the Zoom plugin (partner-built, in Anthropic's knowledge-work-plugins repository) answers by running context, meaning the surface of the Zoom client where the app is loaded. User APIs are available in all eight contexts, so the greeting can appear anywhere. Meeting APIs vary. They are fully available in `inMeeting`, `inWebinar` and `inCollaborate`, limited in `inImmersive` and `inCamera`, and unavailable in `inMainClient`, `inPhone` and `inChat`. The meeting panel therefore can't rely on Meeting APIs in the main client panel, Zoom Phone or Team Chat, and has only limited ones in the full-screen Layers view and camera mode.